**Preparing a handler for events that aren't sent yet**

Two organization webhook event types on the Claude API (beta) can be registered today even though Anthropic doesn't send them: `user_profile.enforcement_action_opened` and `user_profile.enforcement_action_resolved`. They concern enforcement actions, meaning restrictions or bans on your user profiles. A developer can create the endpoint and build a handler, but should expect no deliveries of these types.

This Python script reads an Admin API key from `ANTHROPIC_API_KEY`, creates the endpoint, and then prints the organization's endpoints:

```python
import anthropic

client = anthropic.Anthropic()

endpoint = client.beta.organization.webhooks.create(
    url="https://example.com/anthropic-webhooks",
    name="Enforcement actions",
    enabled_events=[
        "user_profile.enforcement_action_opened",
        "user_profile.enforcement_action_resolved",
    ],
)
print(endpoint.id)

endpoints = client.beta.organization.webhooks.list()
for endpoint in endpoints:
    print(f"{endpoint.id}: {endpoint.url} ({endpoint.state})")
```

**The create call.** It returns the endpoint's fields along with `signing_secret`, which list responses leave out, so production code stores the secret from this response. The same call registers other events: put `external_key.failed` and `external_key.recovered` in `enabled_events` to hear about customer-managed encryption keys.

**The list call.** The loop shows each endpoint's ID, URL, and state.

**What silence means.** A quiet endpoint says nothing about your user profiles, because the two events aren't delivered. To learn where enforcement stands, list your profiles by enforcement status. Any profile that appears in none of those lists has no open action.